**Q: I've handled freight quotes for years and want exact tool names before I add anything. What does the Flexport plugin in the Claude marketplace offer for quotes and pricing?**

The Flexport plugin's listing includes six quote and pricing tools, each with the `rates_` prefix. Three have "quote" in their names: `rates_browse_quote_requests`, `rates_get_quote_request_details` and `rates_get_quote_details`, so quote request details and quote details are separate tools. One, `rates_request_rate`, is named for requesting a rate. The last two refer to instant prices: `rates_search_instant_price` and `rates_evaluate_total_price_from_instant_price_search`. The listing describes the plugin as helping users review quote requests and pricing and request rates. Its two booking tools, `rates_instant_book` and `rates_book_without_rate`, share the same prefix.